**Q: Quick one: name some Claude tools where I skip the execution step. Any catch?**

`web_search`, `web_fetch`, `code_execution` and `tool_search` are examples. Claude Platform calls them server tools: they run on Anthropic's infrastructure, and their results normally reach you directly, with no execution for your code to handle.

There is one catch, and it involves parallel tool calls, meaning several tools called at once in one response. If Claude puts a server tool call in the same parallel group as one of your client tools (tools your application runs, such as a function you defined), you can't count on seeing the server tool's results directly that way. Plan for that case whenever a request offers both kinds of tool.